**Can the last pipeline step be skipped when nothing changed?**

It should still run. A Claude Enterprise plugin that is pinned (held on one version) is always shielded from your own pipeline's uploads, yet an administrator's save in claude.ai does not always stay held back. Sending the wanted version again, even one that members already have, re-establishes the pin through the Plugins API and cancels any wait each time the request succeeds. So end every run, promotion or not, with this call:

```
POST /v1/organizations/plugins/{plugin_id}

{"served_version_id": "<the version you want served>"}
```